# Design Note: Keeping an API Key Away from a Multi-Tenant Agent

**Goal.** An Agent SDK application serves several tenants and must call an API that requires a key. The agent should be able to make those calls without ever seeing the key.

**Boundary placement.** A security boundary separates components with different trust levels, and in this design a Docker container is that boundary. As with any isolation technology (sandbox, container or VM), the Agent SDK application itself runs inside the boundary, and the controls restrict what it can reach from there. The key stays outside, so it remains protected if something goes wrong in the agent's environment.

**Credential flow.** A proxy on the host injects the key into requests. This pattern suits multi-tenant deployments and also agents that process untrusted content.

**Network path.** These `docker run` options shape the traffic:

```bash
--network none \
-v /var/run/proxy.sock:/var/run/proxy.sock:ro \
```

Under `--network none`, the container can neither resolve DNS names nor connect directly to another host. The mounted Unix socket gives code in the container a path to the host proxy. Besides injecting credentials, the proxy can be set up to enforce a domain allowlist and to log all traffic.

**Localhost relay.** When `ANTHROPIC_BASE_URL` or `HTTP_PROXY` is set to a port on `localhost`, that port has to be relayed to the socket from inside the container.

**Known limitation.** The allowlist controls destinations, and within it the agent can send data to any allowed domain. The design therefore lists only the domains that the agent needs.